Calling `client.beta.deployments.create` from the Python SDK registers a Claude Managed Agents scheduled deployment (beta), which starts agent sessions on a cron schedule. This call uses an existing `agent` and `environment` and fires at 20:00 New York time on cron day-of-week 5:

```python
deployment = client.beta.deployments.create(
    name="Weekly compliance scan",
    agent=agent.id,
    environment_id=environment.id,
    initial_events=[
        {
            "type": "user.message",
            "content": [{"type": "text", "text": "Run the weekly compliance scan."}],
        },
    ],
    schedule={
        "type": "cron",
        "expression": "0 20 * * 5",
        "timezone": "America/New_York",
    },
)
```

The `user.message` in `initial_events` starts the work of every session.